Tariq maintains the recipe and supplier knowledge base for a catering company. He has been bumping certain documents upward by hand-written rules whenever chefs complain about search order, and the rules keep multiplying. He wants one repeatable procedure instead.

Re-ranking with Claude, as described in the Claude Academy course on Claude with Google Cloud's Vertex AI, gives him that procedure. Re-ranking means having an LLM reorder search results after retrieval, and it runs in four steps:

1. Run the existing hybrid search, which queries a vector index and a BM25 keyword index.
2. Merge the results as before.
3. Send the merged results to Claude with a re-ranking prompt.
4. Get back a reordered list of the most relevant documents.

The first two steps are the search Tariq already has. Steps three and four are new, and they add an LLM call, with its latency and cost, to every search.